On Monday, Tomás connected Claude Code to his bug tracker's remote MCP server, saw the sign-in return to port 3118 on his machine, and added that exact address to his authorization server's allowed list. On Tuesday the sign-in failed with a different number in the address. He has been adding ports by hand ever since.

That list won't keep up. Claude Code is a native OAuth client, and it uses an RFC 8252 loopback redirect: after sign-in, the user is sent back to an address on their own machine. The port is ephemeral and varies per session, so this is only one example:

```text
http://localhost:3118/callback
```

Tomás should change his authorization server to accept a loopback redirect on any port, matching `http://localhost/callback` and `http://127.0.0.1/callback` with the port component ignored.